**I want Claude to build me an interactive diagram for a class I'm taking, but I have no idea how detailed my request needs to be. Do I have to write a full technical spec first?**

No. Write the prompt to Claude as a design brief covering four things: the subject you're learning, the way you want to interact with it, where the data comes from, and the look you expect. For an anatomy explorer, that could mean hover and click interactions, an illustration package from npm, and warm colors with serif headings. The first version can be looser than that. Start by describing the experience you want, then add technical constraints to the prompt as you find out what trips up the build.